**Retention periods and moved Claude Design work**

A retention period that covers artifacts also applies to projects and design systems moved from standalone Claude Design to Claude, including those that have already moved. If an organization has such a period and nobody opens the moved item for that long, it can be permanently deleted. The period begins on the day of the move, and it restarts whenever someone opens or edits the artifact.